**Question: Our main repo gets a flood of PRs, and honestly only some need Claude's review. Can we opt in case by case?**

Yes. Have an Owner or Claude Ship admin set the repository's **Review runs** setting in Claude Code Review to **Manual (@claude review)**. Reviews then run on request. This comment on a pull request asks for one:

```
@claude review
```

This comment also subscribes the pull request to reviews on subsequent pushes:

```
@claude review always
```

Manual suits high-traffic repositories where you want to opt specific pull requests in. It's also useful when you'd like reviews to begin only once a pull request is ready. Requesting a review needs write access to the repository, and `@claude review always` is for pull requests that aren't drafts or from forks.